**Q: I put `TMPDIR` in the `env` block of my project's `.claude/settings.json` and nothing happened. Am I right that Claude Code doesn't allow that one at project level anymore?**

You're right. Since Claude Code 2.1.251, the `env` block of project-level `.claude/settings.json` no longer sets these variables:

- `CLAUDE_CONFIG_DIR`
- `CLAUDE_CODE_TMPDIR`
- `TMPDIR`, `TMP` and `TEMP`

Set them in your shell, your user settings, or managed settings instead. The restriction is about the project-level file, so moving `TMPDIR` to any of those three places is the fix. The same goes for the other listed variables if your project file tries to set them.